**Discarding text that arrives before the answer**

Kiosks in a science museum stream replies from `claude-opus-5-5` to visitors' questions. The kiosk code receives a stretch of reasoning text first, throws it away, and shows a spinner until the real reply begins. Children wander off during the wait.

That early text is a summary of thinking, the work Claude does before it answers. Since the kiosk never shows it, the developer can set the thinking `display` value to `"omitted"`. The Claude API then sends no thinking text ahead of the streamed answer, so the answer can start sooner, and the client has no thinking text to filter out.

Two limits apply. The speed benefit concerns streamed responses. The cost does not drop either, because the full thinking is billed with any `display` value, including `"omitted"`.